A solo developer installs Anthropic's TypeScript SDK to build an agent that renews library books on a city website, and looks in vain for a bundled browser to launch. None is there. The beta browser and computer toolsets in the Python and TypeScript SDKs come without a browser, a desktop, a ready-made driver, or a URL policy, and the developer brings each of these.

The SDK's part is the connection: it runs the configured checks, passes approved calls to the driver, and builds the `tool_result`. The driver is the code that operates the browser or desktop. The quickest start is a driver from a provider. If none fits, write one using a browser automation library such as Playwright. A URL policy, the check run before `navigate` calls, is also the developer's to write.